**Why moving to Claude Tag involves no uninstall**

An admin planning a move off the earlier Claude in Slack does not need to remove anything from the Slack workspace. The reason is that the old product and its replacement, Claude Tag, are two versions of one `@Claude` Slack app. If the earlier install predates a permission that Claude now uses, `@Claude connect` says so during pairing. A Slack admin then clicks the install link in that reply and approves the consent screen, which installs over the existing app. In all other cases the Slack app itself needs no action.